A training coordinator at an engineering firm sees one line on her adoption chart drop sharply the week after the company changed how people work with Claude. Staff insist they rely on their usual skills as much as before.

Both can be true. Her chart plots the `anthropic-skills` row from `GET /v1/organizations/analytics/plugins`, the Get Plugin Usage endpoint in the Claude API's beta organization analytics. That row gathers skills that the Claude desktop app adds to some of its Cowork and Claude Code sessions, and skills used in chat or in cloud sessions almost never add to it. It can fall while skill use holds steady, for example when work moves to chat or cloud sessions after Chat and Cowork unified (Cowork's features inside claude.ai chat) is turned on. The analytics `/skills` endpoint is the one for tracking skill use.